By Friday afternoon, Mei, who leads a small team at a language-learning app, has five leftovers: notes from Monday's planning call that nobody turned into to-dos, a marketing push without a written outline, a recap of the two-week development cycle, a pile of unsorted incoming asks, and a doubt about whether support meets its promised response times.

Her team works in monday.com, and the monday.com AI Connector in the Claude marketplace lists a job for each leftover. With the connector, agents can convert meeting content into meeting tasks, which handles the call notes. They can create a campaign brief and produce a sprint summary. They can perform request triage, the sorting of incoming requests. Agents can also monitor SLA performance, where SLA stands for service-level agreement, which speaks to her question about response times.